**So every invoice-chase reminder includes a "pay by this date" line, correct?**

Only the Firm ones add that. The invoice-chase skill in Anthropic's Small Business plugin picks one of three tones from a customer's payment history, and each tone has its own rule for what is added to the standard invoice details in the email body. Firm emails, used for customers scored `repeat-late`, add one deadline sentence, such as "Please remit by [date]". Gentle emails, used for `good-payer` customers, add one acknowledgment sentence instead, such as "I know things get busy". Neutral emails, used for `occasionally-late` customers, add nothing and give the facts only. All three still state the invoice's original due date and the days overdue.